To measure how many Claude Code sessions each developer runs per day, how much code changes, and how tools get used, an organization on the Claude Platform calls the Claude Code Analytics API. The credential it needs is a Console Admin API key, which begins with `sk-ant-admin01-` and comes from an organization admin working in the Claude Console. That same key cannot call the Claude Enterprise Analytics API, a separate API for Claude Enterprise organizations with a different key type.